Two applications that share one Claude Platform workspace can't be split so that only one has its encrypted prompts and responses written to the organization's own bucket. Enterprise Frontier Safeguards (EFS), the beta Zero Data Retention offering for eligible organizations that does this, reaches every request and every model in a workspace after it takes effect. To cover the first application and leave out the second, put them in separate workspaces and configure EFS only on the workspace that the first one uses.